An accounts-payable startup has Claude key invoices into an old desktop bookkeeping program. Reading the logs, the developer notices that many responses contain several actions at once, such as a click, some typing, and then a picture of the screen, and she wonders whether that last request is wasted work.

It has a purpose. With the computer use tool on the Claude API (`computer_toolset_20260801`, on supported models such as Claude Opus 5.6), several `tool_use` blocks returned in one response form a batch action. Claude Opus 5.6, like the other models that support the toolset, typically ends a batch with `screenshot` so it can observe the outcome before determining its next step.

Her application should run the blocks in order and answer the final `screenshot` call with a `tool_result` that holds an `image` block and carries `"toolset_name": "computer"`. The word "typically" matters: some batches end without a screenshot.